`phone:read:monitoring_group` and `phone:read:list_monitoring_groups` are two different Zoom Phone granular OAuth read scopes, each written with an `:admin` or `:master` suffix. According to the Zoom plugin's granular scopes reference in anthropics/knowledge-work-plugins, the first belongs to the endpoint "Get monitoring group by ID". The second belongs to "Get a list of monitoring groups on an account".

```
phone:read:monitoring_group:admin
phone:read:monitoring_group:master
phone:read:list_monitoring_groups:admin
phone:read:list_monitoring_groups:master
```